# Porting checklist: a `computer_20251124` agent moves to Amazon Bedrock

This checklist covers an agent that drives a desktop with Claude's computer use tool, version `computer_20251124`, and also uses the bash and text editor tools.

1. **Keep the beta flag.** `computer_20251124` and the older `computer_20250124` are both beta versions, and each requires its own beta header on every request, not only the first. Their parameters are in the beta Messages API reference.

2. **Check the model.** Amazon Bedrock widens the list for this version. There, Claude Fable 5.2, Claude Mythos 5.2, Claude Opus 5.5, Claude Sonnet 5.5, and Claude Haiku 5.5 also accept `computer_20251124` with `computer-use-2025-11-24`. Don't assume this carries over elsewhere: Claude Opus 5.5 on the Claude API accepts only `computer_toolset_20260801` and returns a 400 error for earlier versions.

3. **Put the value in the right place.** Bedrock's InvokeModel API (`bedrock-runtime`) takes it in the `anthropic_beta` array of the request body instead of in a header. The relevant body fields look like this:

```json
{
  "anthropic_beta": ["computer-use-2025-11-24"],
  "tools": [
    {
      "type": "computer_20251124",
      "name": "computer",
      "display_width_px": 1024,
      "display_height_px": 768,
      "display_number": 1
    }
  ]
}
```

4. **Know the SDK form.** Code that passes the header through an SDK uses the beta namespace and `betas`, which is spelled `Betas` in C# and Go, `.addBeta()` in Java, and `.add_beta()` in Rust.

5. **Leave the companion tools alone.** The header exists for the computer use tool. Bash and text editor tools in the same request don't need it.

6. **Count all the tokens.** Computer use follows standard tool use pricing. Screenshots returned in tool results are billed as image input, execution results sent back to Claude consume tokens, and the bash and text editor tools have token costs of their own.